**Q: Who actually decides which models the subagents use in the Claude Code Migration Kit, and what happens if they just run on whatever the default is?**

The human decides. In Anthropic's Claude Code Migration Kit, the model plan is set at the feasibility gate, in prompt 00's Model plan section. It binds every post-feasibility prompt: 01 through 06 take the chosen tiers as explicit `[model]` placeholders. The kit's CLAUDE.md calls running subagents on an untriggered default a process violation. Claude is told to log it in the deviation log, which is the Deviation log section of RULEBOOK.md.